**Undelivered approvals, rejections, and shutdown messages in an agent team**

When the lead of a Claude Code agent team approves a teammate's plan and the mailbox write fails, the error identifies which message was lost. The same holds for a plan rejection, a shutdown request, and a shutdown rejection. The teammate's own plan submission (the `plan approval request`) is not in this group and fails with different wording. For these four, the error follows this pattern:

```text
Failed to write the <message> to <name>'s inbox — nothing was sent
```